**How to equip a capacity planner to ask for higher rate limits**

On Claude Platform on AWS, a rate limit increase is requested from the **Rate limits** page of the Claude Console. The two IAM actions behind the request have no public API route, so the planner works in the console.

1. Allow console sign-in with `AssumeConsole`. It authorizes the AWS Console federation flow, which starts from the Claude Platform on AWS service page. The action has no route and no workspace ARN binding, so it takes `Resource: "*"`.
2. Add `ListAccountRateLimitIncreaseRequests`, which authorizes seeing the **Request higher limits** button, and `CreateAccountRateLimitIncreaseRequest`, which authorizes sending the request. Both are account-scoped, and a workspace ARN in `Resource` does not grant them.
3. Make sure the planner signs in with the Claude Console Admin role, because the button needs it as well.

```json
{
  "Effect": "Allow",
  "Action": [
    "aws-external-anthropic:AssumeConsole",
    "aws-external-anthropic:ListAccountRateLimitIncreaseRequests",
    "aws-external-anthropic:CreateAccountRateLimitIncreaseRequest"
  ],
  "Resource": "*"
}
```

Someone who only monitors limits can skip steps 2 and 3, since viewing limits on that page bypasses IAM action checks.

Weigh what comes with this grant. The console session covers the whole organization instead of one workspace. On pages that bypass IAM checks, both the Admin and Developer roles see organization-wide usage, cost, and rate limits regardless of IAM policy. As an Admin, the planner can also view request metadata on the **Logs** page and change settings outside IAM, including organization and per-workspace spend limits. Choose a person who may see and act on the whole organization.